Up to 25 subagent calls ran at once, one call for each part of the corpus, when Anthropic tested orchestration on its internal defect-search benchmark (planted defects in Python source split into 201 parts). Delegation was kept fixed: a single predefined agent served as the subagent, and neither inline agents nor dynamic workflows were enabled. The subagent kept its model's default effort, while the orchestrator directing it was set to `high`. The feature behind this setup is multiagent orchestration in Claude Managed Agents, with the type `multiagent_20261001`.